**Transcripts stay until you remove them**

A finished session does not erase its own record. In Claude Managed Agents, including sessions that use memory stores inside self-hosted sandboxes, the session is a stateful resource and its transcript remains until deleted. Zero data retention (ZDR) eligibility does not extend to this feature, apart from self-hosted Managed Agents covered by Legacy ZDR. Availability is beta on the Claude API, accessed with the beta header `managed-agents-2026-04-01`.